Step six of the runbook for a fitness-coaching app says, "Withdraw our encryption key, and nothing Anthropic holds about us can be read." The engineer reviewing the runbook needs to know whether that line is accurate.

It overstates the case. The app's Claude Platform workspace uses a customer-managed encryption key (CMEK), which encrypts stored data under a key the customer supplies. Safety screening metadata isn't under that key. Anthropic retains it under Anthropic-managed encryption, so revoking the CMEK key leaves it readable. The metadata comes from Anthropic's automated safety scans and includes items such as pattern identifiers and match indicators. It is not conversation content.

Step six should therefore say that revocation doesn't reach safety screening metadata. It should also note that, in three narrow cases, Anthropic may preserve specific records under its own encryption.